**Pairing session transcript: a first Claude call in TypeScript**

Two developers are writing a product-description script with the Anthropic TypeScript SDK (`@anthropic-ai/sdk`), the TypeScript and JavaScript library for the Claude API.

**Ines:** I typed `new Anthropic()` with no arguments. Where does the key come from?

**Tobias:** From the environment. The default is `apiKey: process.env["ANTHROPIC_API_KEY"]`, so you can leave it out when that variable is set. What kind of key is yours?

**Ines:** A personal key, scoped to the organization.

**Tobias:** Then the request also has to carry the workspace ID in the `anthropic-workspace-id` header. The same goes for a service account key with organization scope. The SDK offers a per-request option for it.

**Ines:** Noted. I don't remember the parameter names for the call.

**Tobias:** Annotate the object and the result. Type definitions ship for all request parameters and response fields.

```typescript
const client = new Anthropic();

const params: Anthropic.MessageCreateParams = {
  max_tokens: 1024,
  messages: [{ role: "user", content: "Describe a ceramic mug in one sentence." }],
  model: "claude-opus-5-6"
};
const message: Anthropic.Message = await client.messages.create(params);
```

**Ines:** One object goes in, and I await the call. What does `max_tokens` control?

**Tobias:** Hover over it. Each method, parameter and response field has a docstring, and most modern editors show it on hover.

**Ines:** Can I print `message.content` as the sentence?

**Tobias:** No, it isn't one string. It holds content blocks, and each block has a `type`. Loop over them and read `text` only after checking for a text block:

```typescript
for (const block of message.content) {
  if (block.type === "text") {
    console.log(block.text);
  }
}
```